Step 4 of the `termination-review` skill in Anthropic's employment-legal plugin covers severance and release. Working from the standard severance practice recorded in `~/.claude/plugins/config/claude-for-legal/employment-legal/CLAUDE.md`, Claude asks whether severance is being offered, whether it follows a formula or is discretionary, and whether a release is required. The skill's guidance is that a release is usually required when severance is paid, because the severance is the consideration for the release.